The Docker Compose deployment of a Claude Enterprise MCP tunnel has four host-side prerequisites. It needs a Linux host or VM running Docker Compose 2.24 or later, and a user who has access to both Docker and `sudo`. It also needs two tools: cosign 3 or later, which checks the release signatures, and OpenSSL 3.